`try_next()` is the method for reading streams in the Anthropic SDK for Rust, and it is written like this:

```rust
try_next().await?
```

The rule in the repository's `CLAUDE.md` covers `auto_pager()` and `pages()` as well as the other streams. Each of these values is also a `Stream`, so it can be read with `try_next().await?` or used as a `Stream`. Dropping a stream cancels it.